A data team runs an agent that reprocesses warehouse sensor logs, with scripts and calls that are often still in flight while the agent moves on. One run ended further above its spending limit than the team had allowed for. They had assumed the excess could be one model request at most.

The agent runs on Claude Managed Agents with a session budget, a cap on list cost (consumption priced at public rates). The platform checks the cap before each model request, which ordinarily limits the overshoot to one model request per running thread. Async tools change that picture. When a budgeted session uses async tools, scripts and calls still open at the cap can continue, so the cost can go further past it.

For this workload, the team should set `max_list_cost` at session creation below the true amount they can tolerate, leaving headroom for work still open when the cap is reached.